**What does interrupting a session actually stop?**

*If I send `user.interrupt` in Claude Managed Agents, is everything halted and rolled back?*

It halts the model response right away, but nothing is rolled back. In Claude Managed Agents (beta), the `user.interrupt` event stops the response immediately, though a tool call that is already running can complete first. The session then goes `idle` and picks up again on your next message.

Workflow runs are the exception. An interrupt ends none of them, and an open run can keep the session `running`. To stop those, also send a `user.message` asking the agent to stop its runs.

Anything the agent did or sent before the interrupt stays done.